"I only need the projects that cost us something lately, and I don't want to build an integration to find them," says the lone developer at a veterinary clinic network, who is preparing a one-time labeling run in claude.ai.

A download covers this. On the spend by project or tag page, under **Organization settings** in claude.ai, **Export CSV** produces a file with the IDs that Claude Platform's project tag endpoints (beta) take. He needs a role that can view spend by project. He picks a period, up to the last 30 days, and groups by project. The IDs are in the **Project ID** column.

The file covers both kinds of project, classic projects and those in the new projects experience, but only ones with spend in the chosen period. A project that spent nothing in that window is absent.